**Reviewing a colleague's agent config. It takes in text from outside people. What combination should make me block the merge?**

Block it if the agent reads untrusted input and also has `always_allow` as the permission policy on any tool that writes files, runs commands, or changes records. Anthropic's recommendation for Claude Managed Agents (beta) is that no agent combine those two things.

To do the review, list the tools and the credentials the agent holds at the point it reads that input, such as a customer's ticket. Then check the `permission_policy` on each tool in those three categories. The general guidance for that setting is `auto` on most tools, and `always_ask` where changes outside the sandbox can't be undone or where relayed end-user text alone should not make the tool run.